Unlinking, in Anthropic's linked billing beta, ends the connection through which a customer's Claude Console organization pays for requests made by a platform's app. It usually stops new calls within about 10 seconds. Calls that are already running finish and are billed to the customer. The platform should show the customer a clear message and give them a way to link again.